**Comparison: what context editing, compaction and memory each do to an agent's information**

The Claude API offers three patterns for agents that run for a long time. They differ in what happens to the information they touch and in how long their effect lasts.

| | Context editing | Compaction | Memory |
| --- | --- | --- | --- |
| Sign that it is needed | Old tool results and completed thinking accumulate over many turns | The conversation is likely to reach or exceed the context window limit | State has to be available after the conversation ends |
| What it does | Clears tool results and thinking blocks | Summarizes earlier context into a compaction block | Lets Claude read and write files in a memory directory |
| Produces a summary | No | Yes, on the server side | No |
| Scope | One session | One session | Across sessions |

Context editing is pruning. Configurable thresholds decide when stale tool results and thinking blocks are cleared, and the transcript stays lean with no summarizing involved.

Compaction is condensing. Near the context window limit, the server replaces the need for the full earlier context with a summary held in a compaction block. An application that uses compaction has to treat its handling of `response.content` as critical.

Memory is the only one of the three that carries state from one session to the next. Because the state is stored as files, it survives a process restart. Neither context editing nor compaction provides that persistence.

The columns are not exclusive choices. Take an agent that reconciles supplier invoices every night. Its lookups go stale within a run, a large batch can approach the window limit, and its notes on each supplier must be there the following night. Each symptom maps to a different column, and many long-running agents use all three patterns.